Someone working in a shared Slack channel often needs Claude to reach a tool behind their own login without opening that tool to colleagues. Anthropic's announcement of September 24, 2026 addressed this need: Claude may draw on a person's own connectors when that same person asks, no other member can use them, and the requester decides how results appear. The feature is personal connectors in channels, part of Claude Tag.